An Enterprise Frontier Safeguards (EFS) platform on Amazon Bedrock, meaning a company that serves Claude to its own end customers, gives each end customer who uses EFS a separate Bedrock project in the platform's AWS account. The platform links that project to a user profile in its Anthropic organization. Because the user profile identifies the end customer to Anthropic, an issue with one end customer can be isolated from the others.